A finding in Claude Security, the beta capability on Enterprise plans, can be closed in several ways: Marked fixed, Fixed by a merged pull request, or Dismissed as a duplicate, a false positive, an accepted risk, or for some other reason. The field recording that outcome is called Resolution, and an optional Triage note can accompany it. Neither field appears while the finding is still Open.